A machine learning engineer runs the process that executes her agent's tool calls. Her session has several threads, and a slow call in one leaves the others waiting in line.

The worker in the Anthropic CLI (`ant`) runs calls one at a time by default. Version 2.16.0, released 2026-12-03, added `--max-concurrent-calls` to the beta commands `ant beta:worker poll` and `ant beta:worker run`. With a value above 1, the tool calls of different session threads run in parallel. A negative value also runs them in parallel and sets no limit.

```sh
ant beta:worker poll --max-concurrent-calls 4
```

The parallelism applies to calls from different session threads. The release left the default alone, so a worker started without the flag still runs one call at a time.